Claude Opus 4.8 caches a prompt prefix from 1024 tokens upward, and Claude Opus 5 does so from 512. For an application that upgrades from the first model to the second, prefixes that fall between those lengths change behavior. Their `cache_control` markers did nothing on Opus 4.8 because the prefix was under the minimum cacheable length; on Claude Opus 5 the same markers create cache entries, and the caching code needs no change.